**Checking the tunnel client's connection on a Helm deployment**

`relay authenticated` is the message that the `tunnel-client` container logs when Anthropic accepts the connect token of a Claude Enterprise MCP tunnel. After deploying the tunnel stack to Kubernetes with Helm, list the gateway pods and then search the tunnel client's log for that message:

```bash
kubectl -n mcp-tunnel get pods -l app.kubernetes.io/component=gateway
kubectl -n mcp-tunnel logs -l app.kubernetes.io/component=gateway -c tunnel-client --prefix --tail=-1 |
  grep -E "relay authenticated|at capacity"
```

The first command reports the readiness of the pods. The second keeps only the log lines that contain `relay authenticated` or `at capacity`.